**Q: What is `organization_binding_mismatch`? History untouched, same model.**

It points to the account, not to an edit or a model switch. In the Claude API's `input_transformations` response field, which appears when you send the `thinking-binding-controls-2026-08-01` beta header, this reason means a thinking block was sent by another account. It applies to blocks from Claude Fable 5.2, Claude Mythos 5.2, Opus 5.6, Sonnet 5.5+ and Claude Haiku 5.5. It is distinct from `prefix_binding_mismatch` (your history changed) and `model_binding_mismatch` (the current model cannot read the block). Check whether the transcript is being replayed under a different account from the one that produced it. As with any dropped thinking block, you are not billed for it.